A member with no spend limit for one period is not necessarily uncapped, because periods resolve independently and a different period may still set a cap. The Anthropic Terraform provider (public beta) shows the missing limit as `null` for that row's `period` only. Where a limit exists, it appears as a non-negative integer decimal string counted in the minor unit of `currency`, such as cents for USD. This value is `amount` on each entry of `items` in `anthropic_beta_effective_spend_limits`.

```hcl
data "anthropic_beta_effective_spend_limits" "report" {}

output "limit_by_row" {
  value = [for row in data.anthropic_beta_effective_spend_limits.report.items : [row.period, row.amount]]
}
```